**Making sure a Skill's libraries will be there**

An Agent Skill whose scripts import libraries depends on what the code execution environment offers, and this varies by platform: claude.ai can install from npm and PyPI, while the Claude API cannot install packages at runtime. Two authoring steps address this. First, confirm against the Code execution tool documentation that every needed package is available. Second, record those required packages in the Skill's main instruction file, `SKILL.md`.